**Letting the gateway hold the cloud credentials**

An organization's LLM gateway, the proxy that sits between Claude Code and the model provider, holds the cloud provider's credentials in the gateway setups for Amazon Bedrock, Google Cloud's Agent Platform, and Claude Platform on AWS. Claude Code therefore should not sign requests with those credentials itself. A skip-auth variable turns that signing off, and each provider has its own: `CLAUDE_CODE_SKIP_BEDROCK_AUTH=1` for Bedrock, `CLAUDE_CODE_SKIP_VERTEX_AUTH=1` for Agent Platform, and `CLAUDE_CODE_SKIP_ANTHROPIC_AWS_AUTH=1` for Claude Platform on AWS. In PowerShell, the Bedrock variable is written this way:

```powershell
$env:CLAUDE_CODE_SKIP_BEDROCK_AUTH = "1"
```